**Self-test: true or false on Claude Platform admin credentials**

**1. Console Admin API keys are created on the Claude Console's API keys page.**
False. The **API keys** page lists Developer API keys, the keys that call Claude, which the Console names simply "API key". Admin keys have their own page at `platform.claude.com/keys/admin-keys`.

**2. You can restrict a Console Admin API key to the Claude Code Analytics API.**
False. This key offers no scope selection. It manages the Console organization where it was created, and its holder can also call the Admin API, the Usage and Cost Analytics API, the legacy Usage and Cost API, and the Rate Limits API. The Compliance API Activity Feed is included if the Compliance API was enabled before creation, and the Safety Cases API is included if it was available at creation.

**3. The Rate Limits API is read-only for this key.**
False. It reads the organization's rate limits and also sets workspace limits.

**4. Token cost and Claude Code productivity come from different APIs.**
True. The Usage and Cost Analytics API covers token usage and cost, while the Claude Code Analytics API covers Claude Code productivity.

**5. A Console Admin API key can manage federation.**
False. Service accounts and federation are managed only with a token that has the `org:admin` scope. By default, sensitive actions such as inviting members need a token as well.

**6. Claude Platform on AWS calls for an Admin API key.**
False. Both Claude Platform on AWS and Claude Models on Google Cloud (Anthropic managed) use that platform's credentials instead.